**What happens to a message you send to a project**

Paste three unrelated tasks into one message and you get separate threads, each a session working in parallel. Send a new piece of work and it lands in a fresh thread or joins one already active in the same area, with Claude saying where it went. Ask something quick and the reply usually appears in place. These outcomes come from how Claude routes messages in the project conversation of Claude Code Projects, a public beta feature for Pro, Max, Ultra, Team, and Enterprise plans.